The `matter.md` template in the regulatory-legal plugin's matter-workspace skill (anthropics/claude-for-legal) has six body sections. Parties names the client and counterparty. Matter type carries a one-line rationale. Key facts runs 2–5 sentences and includes what makes the matter different from the default playbook. Matter-specific overrides, Related matters and Notes on confidentiality follow. The overrides section records any deviation from the practice-level playbook that applies to that matter and only that matter.

```markdown
## Parties
## Matter type
## Key facts
## Matter-specific overrides
## Related matters
## Notes on confidentiality
```